A county IT director in the United States has been asked to present a plan for replacing an aging permitting system. He has two worries: he does not know which step should come first, and he fears his staff would lose control of the work if AI were involved.

Both questions appear on the agenda of "Best Practices for Government: IT Modernization with Claude," an on-demand webinar from Anthropic. It is aimed at chief information officers (CIOs) and IT modernization leaders at U.S. public sector organizations, so his role fits the intended audience. The webinar lists four things that viewers will learn: where to start, how to keep their team in control, how to modernize securely, and what's new from Claude for the public sector. The first two topics correspond to his worries, and he can watch the session on demand before drafting his plan.